**The workspace listing gives me `first_id` and `last_id`. What am I supposed to do with them?**

They are ready-made pagination cursors. In a response from the Claude API's List Workspaces endpoint (`GET /v1/organizations/workspaces`, beta organization API), `last_id` is the ID of the final item in the `data` list. Send it as the `after_id` query parameter to get the next page. `first_id` is the ID of the opening item in `data`, and sending it as `before_id` gets the previous page.

Each field is typed as a string or null, so your code should handle a null value. Going backward isn't possible when you filter by `user_profile_ids[]`, because `before_id` isn't accepted with that filter.